`user` messages in remote sessions are not always limited to what the sender wrote, because Anthropic's servers can add text intended for Claude. This can happen in any remote session. The transcript that the Compliance API returns to a Claude Enterprise organization omits some of the added text, and the part that stays is not always marked as having been added.